Customers of Amara's online booking tool describe problems in long, rambling messages. As the only support agent, she rereads each one to dig out what the person clicked, what went wrong and which browser they used.

The email-agent demo in `anthropics/claude-agent-sdk-demos` lets a one-click action ask AI to do that extraction. In the Actions Specification (v2) example `forward_bugs_to_engineering`, the TypeScript handler builds a prompt containing the email's `from_address`, `subject` and `body_text`, then calls:

```typescript
const analysis = await context.callAgent<string>({
  prompt: analysisPrompt,
  maxTokens: 1000
});
```

The `analysisPrompt` string asks for five things in a structured format: steps to reproduce (if mentioned), expected behavior, actual behavior, the user environment (browser, OS, version), and any error messages or screenshots mentioned. The result is typed as a string, and the handler places it in the email that goes to engineering, above the customer's original text.